A general counsel is asked to approve a sales tool that scores leads with AI. She has one contract from one company, but she suspects several businesses sit behind the product.

Anthropic's claude-for-legal repository addresses this in its `vendor-ai-review` skill, which tells Claude to map the AI stack before reviewing terms, because modern AI deployments are layered. It lists five layers:

1. The end-user SaaS application the organization signs up for, such as a CRM with AI scoring.
2. The API gateway or orchestration layer (e.g., Azure OpenAI Service, AWS Bedrock, Google Vertex, LangChain-hosted), which is often invisible but always has its own terms.
3. The model provider (e.g., Anthropic, OpenAI, Google, Meta).
4. The hosted knowledge base or RAG source, such as a vector database, third-party data corpus or retrieval service.
5. Additional subprocessors for analytics, logging or fine-tuning.